A running sandbox can lose its mount points if the embedding program cleans up after a wrap that failed. The failed wrap needs no cleanup, because throwing already released whatever it held. In Anthropic Sandbox Runtime (srt), the rule is therefore to skip `cleanupAfterCommand()` whenever wrapping a command ended in an error, such as a wrap-time `LinuxSandboxProfileError` on Linux.